**Q: I've maintained plenty of monorepos, so I assume shared dependencies in claude-code-playground go in one package manifest at the top level. Is that how Claude is told to set it up?**

It is the opposite. The `CLAUDE.md` of Anthropic's repository anthropics/claude-code-playground requires each entry to be self-contained. An entry's dependencies, lockfiles, scripts and instructions all live inside that entry's own folder. For the repository root the file is explicit: "Do not add dependencies, package manifests or tooling at the repository root." A demo that needs a package manifest and a lockfile keeps both in its own folder, alongside its scripts and the instructions for using it.